Verifying a Zoom webhook's signature in an Express app should be done against the raw request body, says the orchestration guide for meetings, webhooks and OAuth refresh in the partner-built Zoom plugin of anthropics/knowledge-work-plugins. The guide's sample check places the body inside the message that it hashes, where `ts` is the `x-zm-request-timestamp` header, and falls back to `JSON.stringify(req.body)` when no raw copy exists:

```ts
const rawBody = (req as any).rawBody || JSON.stringify(req.body);
const msg = `v0:${ts}:${rawBody}`;
```

To make the raw body available for this step, the guide's runtime setup notes say to capture it in `express.json({ verify })`.